A consultant has been brought in to review a client's monitoring, and he first wants plain lookups: which accounts he can reach, what alerts exist and what changed lately. The New Relic connector for Claude has listing tools for that inventory:

```
list_alert_conditions
list_alert_policies
list_available_new_relic_accounts
list_change_events
```

When he wants detail on a particular item, the connector also includes retrieval tools:

```
get_dashboard
get_distributed_trace_details
get_entity
get_log_statistics
get_metric_statistics
get_synthetic_check_statistics
```

The names divide neatly: `list_` tools cover alert conditions, alert policies, available New Relic accounts and change events, while `get_` tools cover dashboards, distributed traces, entities and statistics for logs, metrics and synthetic checks. Because the connector is read-only, his review does not change the client's setup.